The head of IT at a public agency has software written decades ago and no team to rebuild it. He would rather hand the whole job to an outside firm than manage it piece by piece. LG CNS Build Factory is aimed at that need. It is a turn-key software development service from LG CNS, the IT services arm of LG Group, and it modernizes decades-old enterprise systems at production scale. Claude Code is its engine. If he asks whether the tool is a side experiment at the vendor, the answer lies in how widely it is used: LG CNS adopted Claude Code as the standard development approach across the Build Center, its technology delivery organization of 200 engineers.